**What counts as "done" for a `runc` setup of self-hosted Claude Managed Agents on Kubernetes? I need acceptance criteria.**

Start by running a session, so that a sandbox pod exists to inspect. Then check three things with these commands:

```bash
kubectl get runtimeclass runc
kubectl -n cma get pods -l anthropic.com/role=sandbox \
  -o custom-columns=NAME:.metadata.name,RUNTIME:.spec.runtimeClassName,NODE:.spec.nodeName
```

First, the RuntimeClass, which selects the runtime and the nodes for sandbox pods, shows `runc` as its handler. Second, the session's pod shows `runc` under `RUNTIME`. Third, the `NODE` column names one of your sandbox nodes, meaning those with the label `cma.anthropic.com/sandbox-node=true` that you reserved for sandboxes alone.